A1 Lane is a plugin listed in the Claude marketplace at claude.com/marketplace/plugins/a1-lane. Its listing describes three tasks that it handles for social posts and videos: drafting them, scheduling them and publishing them. For every destination that a post or video is published to, A1 Lane provides a delivery receipt.